**A worktree survives even with `discard_changes`**

A worktree that is still there after an exit with `discard_changes` may have another agent working in it. Starting with Claude Code 2.1.359, released January 5, 2027, a worktree was kept when an agent team teammate or a subagent was still using it, even if that option was given. The change was made to `ExitWorktree`.